For straightforward API failures at T-Mobile, finding the root cause took less than half the time it once did, Anthropic reported on December 17, 2026. Lower investigation effort also lets engineers take up more issues, among them ones that touch few people and would otherwise be hard to diagnose or prioritize. The system responsible is T-Mobile's Claude-powered tool for investigating customer issues, MIRA.